Every question sent to a board game rules assistant carries the same rulebook, re-encoded and embedded in the request body. The developer would prefer to upload it and then simply point at it, while still showing players where each ruling comes from.

The Files API allows that with Claude API citations, for plain text and PDF files alike. The upload returns an `id`, and that value becomes the `file_id` in a `file` source. In the Python SDK:

```python
import anthropic

client = anthropic.Anthropic()

# file_id is the id returned by the Files API upload
cited_response = client.messages.create(
    model="claude-opus-5-6",
    max_tokens=1024,
    messages=[{
        "role": "user",
        "content": [
            {
                "type": "document",
                "source": {"type": "file", "file_id": file_id},
                "citations": {"enabled": True},
            },
            {"type": "text", "text": "Summarize this document."},
        ],
    }],
)
```

Setting `"citations": {"enabled": True}` on the block turns on references to the rulebook's supporting passages.